A support engineer at a language school gets a ticket saying that Zoom lessons misbehave in the iPhone app. He did not build the app and cannot yet say whether it hosts the meeting inside itself or just hands students a link.

That question is the first check in the Meeting SDK iOS preflight runbook, part of the partner-built Zoom plugin for Claude. The runbook calls it confirming the integration surface: verify that the app is a Meeting SDK embed path for iOS, and not one that uses only a REST `join_url`.

He should also find out how the app was built. The runbook notes that wrapper platforms, which it lists as Web, React Native and Electron, require extra runtime and bridge checks. If the school's app turns out to use React Native, those additional checks belong on his list.